Amara volunteers as maintainer of a public astronomy toolkit. She is drafting instructions for an automatic review and plans to paste each pull request's title and description straight into them, so that Claude has the background.

The custom automations documentation for Claude Code Action advises a different approach. It warns that titles, descriptions, comments and branch names can come from people without write access to the repository. Its advice is to prefer passing only numbers into the `prompt` input, which holds the task instructions, and to let Claude read the rest with its tools, especially in a public repository.

Amara therefore drops `${{ github.event.pull_request.title }}` and `${{ github.event.pull_request.body }}` and keeps the number:

```yaml
prompt: |
  Review PR #${{ github.event.pull_request.number }}.
```

For an issue, the matching number is `${{ github.event.issue.number }}`.